When the Anthropic Terraform provider reads an environment, the `anthropic-beta` header always carries `managed-agents-2026-04-01`, along with whatever values the provider's own `betas` setting holds. If a particular lookup needs further header values on top of those, they go in the optional `betas` list (List of String) of the `anthropic_beta_environment` data source. There is no need to repeat `managed-agents-2026-04-01` in that list. The provider is in public beta and may have breaking changes.